**Worked example: from the flagged lines to the recommended rewrite**

Session 1 of the Claude Cookbook memory tool tutorial (published May 22, 2025) gives `claude-sonnet-4-6` the system prompt "You are a code reviewer." and a multi-threaded Python web scraper whose result count is inconsistent across runs. The steps below trace what Claude Sonnet 4.6 produced.

**Step 1: locate the suspect writes.** Inside `scrape_urls()`, Claude flagged `self.failed_urls.append(result["url"])` and `self.results.append(result)` as not thread-safe. Both write to lists stored on the instance.

**Step 2: look at what a worker returns.** In the fixed class, `fetch_url()` modifies no shared state. It returns a dict with `url`, `status` and `content_length` when the request succeeds, or with `url` and `error` when it catches `requests.exceptions.RequestException`.

**Step 3: collect in the main thread.** This is Option 3, the fix that Claude Sonnet 4.6 recommended:

```python
def scrape_urls(self, urls: List[str]) -> List[Dict[str, Any]]:
    results = []
    failed_urls = []

    with ThreadPoolExecutor(max_workers=self.max_workers) as executor:
        futures = [executor.submit(self.fetch_url, url) for url in urls]

        for future in as_completed(futures):
            result = future.result()
            if "error" in result:
                failed_urls.append(result["url"])
            else:
                results.append(result)

    self.results = results
    self.failed_urls = failed_urls
    return self.results
```

Each `executor.submit(self.fetch_url, url)` call hands one URL to the thread pool and returns a future, an object that later holds the worker's dict. The loop over `as_completed(futures)` reads each dict with `future.result()`. A dict containing an `error` key contributes its URL to `failed_urls`, and any other dict goes whole into `results`.

**Step 4: publish once.** The two local lists are modified by the main thread alone. The assignments to `self.results` and `self.failed_urls` sit after the `with` block, so they happen a single time, when all threads have finished.